**Prompt and Graders sections of a `claude plugin eval` report**

Prompt and Graders are sections placed below the runs in each case of the HTML report from Claude Code's `claude plugin eval`. They show the prompt the case used and, for each grader (a pass/fail check on Claude's output), its rubric or pattern. Their purpose is to let someone who has the report but not the eval suite see what was asked and what counted as good.